**Code execution tool: environment specification**

The code execution tool gives Claude a sandboxed container on the Claude API with a fixed specification:

- Python version: 3.11
- Operating system: Linux-based
- Architecture: x86_64, also called AMD64
- CPU: 1
- Memory: 5 GiB of RAM
- Disk: 5 GiB of workspace storage

The environment is built specifically for running code, with a higher focus on Python, and Claude works in it through Bash commands and file operations.